**Handling an unrecognized memory writer on Amazon Bedrock**

Code that checks who wrote a memory version on Amazon Bedrock may meet a `type` value that it does not recognize. In that case, the beta Memory Versions page of the Claude API reference tells developers to count the writer as unknown. The guidance applies to the type that records a version's writer, a union that includes `BetaManagedAgentsBedrockSessionActor`, `BetaManagedAgentsPersonActor`, `BetaManagedAgentsRoleActor` and two more types. That union is named `BetaManagedAgentsBedrockMemoryActor`.